**Managed Agents security limits do not replace each other**

The security limits in Claude Managed Agents (beta), such as the tool set, permission policies, environment networking and credential limits, are not substitutes for one another. Limiting the environment's hosts is an example. That setting restricts which hosts are allowed, but it does not stop the agent from using a credential on a host that you allowed.